**Should we switch to the newest EFS user profile?**

*My habit is to treat the most recently generated resource as the current one. We already have a user profile approved for our whole application on Claude Platform, and Enterprise Frontier Safeguards setup just produced another. Time to update the ID in our config?*

Leave the config as it is. The whole-application path for Enterprise Frontier Safeguards (EFS), where you answer No to the question about your end users and hold the key and bucket, needs one user profile that's approved for your whole application. You already have it. Keep using any profile that carries that approval, even if setup creates another one. Its ID is the one that belongs in the `anthropic-user-profile-id` header on your requests.